**Q: My request builder serializes every unset field as `null`. Is that harmless for `agent_with_overrides` in Claude Managed Agents?**

No, it changes what the session runs with. `agent_with_overrides` is the session form that alters an agent's configuration for one session, and each of its fields has three distinct states:

- **Omitted:** inherited from the referenced agent version.
- **`null`, or `[]` for list fields:** cleared for the session.
- **A value:** replaces the agent's value in full.

Your builder would wipe `system` and `skills`, where clearing applies in full. The other three fields have exceptions that return 400: `model` can never be cleared, `tools` can't be cleared while effective `skills` is non-empty, and `mcp_servers` can't be cleared while effective `tools` holds an `mcp_toolset` referencing one of the agent's servers. Drop unset keys from the payload so they inherit.